"The top model is out of our price range," says the founder of a small sheet-music editor, whose code-fixing agent runs Claude Opus 5.5 turned up a notch. He has never tried the bigger model turned down.

The dial is effort, a level set per request on Claude Platform, and a more capable model at low effort can cost less than a smaller one at high effort. Anthropic's internal agentic-coding benchmark of 370 repository tasks recorded:

| Configuration, no advisor model | Score | Cost per attempt | Attempts per task |
| --- | --- | --- | --- |
| Claude Fable 5.2 at `low` | 88.9% | $1.05 USD | one |
| Claude Opus 5.5 at `high` | 88.4% | $1.38 USD | five |

The Claude Fable 5.2 figure rests on fewer attempts, and the scores sit half a point apart. Because Claude Fable 5.2 defaults to `high` on the Messages API, his trial has to set `low` explicitly.